**Q: If I clone Anthropic's re:Invent 2025 coding agent demo and forget to set my VPC or role, `make` will just stop with an error, won't it?**

Not with the Makefile that LEARNINGS.md described. In the archived riv2025-long-horizon-coding-agent-demo repository, LEARNINGS.md found `?=` defaults (assignments that apply only when the variable is not already defined) that were specific to the original deployment. With account details replaced by placeholders, they looked like this:

```makefile
AGENT_RUNTIME_ID ?= <ORIGINAL_RUNTIME_ID>
EXECUTION_ROLE_ARN ?= arn:aws:iam::<ORIGINAL_ACCOUNT_ID>:role/claude-code-agentcore-role
VPC_ID ?= <ORIGINAL_VPC_ID>
GITHUB_REPO ?= <ORIGINAL_OWNER>/<ORIGINAL_REPO>
```

Because each of the four variables had a value to fall back on, any new deployer who forgot to override them silently got the wrong values.